A build that takes minutes or a sluggish external lookup would normally leave an agent waiting. The Claude Managed Agents beta offers a way to let the agent continue working and responding to messages in the meantime. On the client side, handle every call when its event comes in. The feature is called async tools, and you turn to it by setting `async_tools` during session creation.